A reconciliation worker, as described in the Zoom plugin guide "Meeting + Webhooks + OAuth Refresh Orchestration", polls a meeting's status over Zoom's REST API. The guide, part of the partner-built Zoom plugin for Claude in anthropics/knowledge-work-plugins, recommends adding one and attaches a condition: the polling happens if webhook lag or failures are detected. It supplements the main path, in which Zoom sends webhooks to the app's ingress, the signature is verified, the event is enqueued, and a projection worker updates meeting state.